The `/customer-research` skill in Anthropic's customer-support plugin defines High Confidence as an answer confirmed by official documentation or an authoritative source, corroborated by multiple sources, and current, meaning verified within a reasonable timeframe. Medium Confidence describes an answer found in informal places such as chat or email but not in official docs, one resting on a single uncorroborated source, or information that may be slightly outdated yet is likely still valid. For Medium, the skill has Claude recommend confirming with a team or person.